A release manager at a large insurer merges changes in the afternoon and cannot tell stakeholders whether they are safe until the next day. He asks whether any team of similar size has shortened that overnight wait.

The CircleCI case study on claude.com, which covers Chunk, the autonomous CI/CD maintenance agent that CircleCI built with Claude, reported such a result. For one large enterprise customer of CircleCI, analysis time dropped from 14 hours to 18 minutes. A team that previously waited until the following morning to know whether a change was safe got that answer in minutes. The figure describes a single customer, so the release manager should treat it as one company's outcome and not as an average across CircleCI's customers.